**Review comments on a Python file-editing backend**

The function below was submitted as part of a handler for the Claude API text editor tool (`text_editor_20250728`). Its argument is the `input` of Claude's `tool_use` block.

```python
def apply_edit(inp):
    if inp["command"] == "create":
        open(inp["path"], "w").write(inp["file_text"])
    elif inp["command"] == "str_replace":
        text = open(inp["path"]).read()
        open(inp["path"], "w").write(text.replace(inp["old_str"], inp["new_str"]))
```

**Blocking: raw path.** `path` is untrusted model output and must never go straight to `open()` (nor to `writeFile` or `unlink` elsewhere). Fix a project root, canonicalize with the built-in path utilities, and reject anything that escapes through `..`, a symlink, an absolute path outside the root, or URL-encoded traversal like `%2e%2e%2f`.

```python
from pathlib import Path
from urllib.parse import unquote

root = Path("/srv/project").resolve()

def confine(raw):
    for form in (raw, unquote(raw)):
        if not (root / form).resolve().is_relative_to(root):
            raise ValueError("path escapes the project root")
    return (root / raw).resolve()
```

Call this before executing any command.

**Blocking: silent overwrite.** `create` replaces an existing file with `file_text`. Make a backup whenever the file is already there.

**Blocking: match count.** This code replaces every occurrence and passes quietly when there is none. `str_replace` must match `old_str` exactly once; 0 matches or more than 1 is an error.

**Incomplete: a missing branch.** Three commands modify files: `create` (`path`, `file_text`), `str_replace` (`path`, `old_str`, `new_str`) and `insert` (`path`, `insert_line`, `insert_text`). Nothing here handles `insert`, and its path needs the same check.